**Q: Hundreds of tool definitions on every Claude API request. How much can I save by sending less?**

A good deal. Tool search, which defers tool definitions, saved 45% in Anthropic's test with 500 tool definitions attached. Deferring the toolset of a GitHub MCP server saved 20%. For tools the task never needs, there was no quality cost, and latency was neutral.

Input trimming more generally, meaning removing input and context tokens the task doesn't need, took a further 21% to 26% off a small triage agent's bill, also with neutral latency. In Anthropic's recommended order, both levers follow prompt caching and the choice of cache duration, with input trimming first and tool search next.